**How to read TRES organization settings**

These steps follow the tres-settings-management skill in the TRES Finance plugin for Claude Code, which reads settings over the TRES MCP GraphQL API.

1. **Establish which org is connected.** Before doing anything else, run `query { admin { orgName } }` and report back to the user with "You're connected to {orgName}."

2. **Check field names instead of assuming them.** The skill tells Claude not to depend on hardcoded field lists. The TRES MCP `introspect` tool discovers available fields and their types dynamically, and it should be called first whenever a field name or enum value needs verifying, or when a user asks "what can I configure?"

3. **Query only what the question needs.** Settings sit under `organizationSettings` inside the `admin` query. No org ID is required, because the auth token determines the organization. Never ask for all fields at once; choose the category that matches the question.

4. **Expand nested fields.** Five fields return objects or lists rather than scalars (single values), so their sub-fields must be listed:
   - `peggedStableCoinsToFiat` (stablecoins treated as equivalent to fiat): `assetName`, `currency`
   - `pricingApiSourcePerAsset` (custom pricing source per asset): `assetName`, `pricingApiSource`
   - `netsuiteCurrencySymbolToInternalId` (NetSuite currency mapping): `currency`, `internalId`
   - `simpleMatchingStrategies` (reconciliation time windows): `beforeRange`, `afterRange`
   - `proofOfFunds` (proof of funds client config): `organizationName`

A question about stablecoin pegs and per-asset price sources could be answered with this query:

```graphql
query {
  admin {
    orgName
    organizationSettings {
      peggedStableCoinsToFiat {
        assetName
        currency
      }
      pricingApiSourcePerAsset {
        assetName
        pricingApiSource
      }
    }
  }
}
```